**Q: From an engineering standpoint, what did Vibecode require from a model, and which Claude capabilities met that bar?**

Vibecode, which lets people build mobile apps from a phone without coding, had three requirements according to Anthropic's case study. The model had to reliably produce clean React Native code for the mobile apps, handle complex backend systems, and orchestrate projects spanning multiple files. All of this had to happen while maintaining consistency on mobile devices. The case study names four Claude capabilities that made it Vibecode's choice for production-quality mobile app development: code generation, multi-file reasoning, tool use, and agentic workflows.